# Review Briefing: Bash Scripts That Use Claude Code Plugin Settings

A reviewer of a Claude Code plugin script that reads or edits `.claude/plugin-name.local.md` (markdown with YAML frontmatter) can ask four questions. Each one comes from the parsing guide in the plugin-settings skill of the plugin-dev toolkit, published in anthropics/claude-plugins-official.

**Does the script put off file access?** The guide's lazy-loading pattern captures stdin with `input=$(cat)` and runs quick checks that involve no file I/O. Its example reads the tool name with `jq -r '.tool_name'` and calls `exit 0` when the tool is not `Write`. The test for `.claude/my-plugin.local.md`, and the parsing, come only afterward.

**Are variables quoted at the point of use?** Settings may hold messages with colons, paths with spaces or regular expressions, and these need careful handling. The guide says to always quote variables, as this line does:

```bash
echo "Message: $MESSAGE"  # Quoted!
```

**Do edits to several fields go through one temp file?** The guide always pairs a temp file with an atomic move to prevent corruption. For multiple fields, a single `sed` command carries one `-e` expression each, its output goes to `"${FILE}.tmp.$$"`, and `mv` replaces the original:

```bash
TEMP_FILE="${FILE}.tmp.$$"

sed -e "s/^iteration: .*/iteration: $NEXT_ITERATION/" \
    -e "s/^status: .*/status: $NEW_STATUS/" \
    "$FILE" > "$TEMP_FILE"

mv "$TEMP_FILE" "$FILE"
```

**Can its parsing be inspected?** For debugging, the guide suggests `set -x` tracing, printing the frontmatter and parsed values to stderr with lines such as `echo "  mode: $MODE" >&2`, and a warning for surprising values, for instance an `enabled` field that is not `true` and not `false`.